**Q: We're pricing a new acquisition next month. Given its name, I assume the valuation-reviewer piece of the Valuation Reviewer plugin is what I should use to underwrite it?**

No, that is the use its description rules out. In the Valuation Reviewer plugin on the Claude marketplace, the `valuation-reviewer` component is meant for quarter-end portfolio valuation review and is explicitly "not for deal-time underwriting." Its work starts from valuation packages that come from a fund's GP (general partner). It ingests those packages for the fund, runs them through the valuation template, and stages reporting for the LPs (limited partners). Reviewing a fund's portfolio valuations at the close of a quarter fits `valuation-reviewer`; underwriting your acquisition at deal time does not.